Getting raw audio to work in a Zoom Video SDK application on Linux takes one package and one config file. The file is `~/.config/zoomus.conf`, which holds a `[General]` line followed by `system.audio.type=default`, and these commands set up both:

```bash
sudo apt install -y pulseaudio
mkdir -p ~/.config
echo "[General]" > ~/.config/zoomus.conf
echo "system.audio.type=default" >> ~/.config/zoomus.conf
```

The package is PulseAudio, which the SDK's raw audio functions depend on. In the Zoom plugin's `video-sdk/linux` skill (anthropics/knowledge-work-plugins), it is described as mandatory, and its setup is singled out as the issue developers hit most often.